**Claude Code told me `MCP server "<name>" connection closed before the tool call was answered`, and I've now checked the service. What next, and do I have to reconnect the server?**

It depends on what you found. This error comes from an HTTP MCP server or claude.ai connector that lost its connection during a call, leaving the outcome unknown.

If the action happened, don't run the tool again. Claude received the error message in place of the tool's result, so tell Claude the outcome yourself.

If the action didn't happen, ask Claude to run the tool again. You don't need to reconnect first, because Claude Code connects to the server again for the next call to one of its tools. That new connection can still fail, which is a separate problem to troubleshoot.